Automatic pause lets risk detection, the self-hosted Claude Managed Agents feature that flags risky sessions, pause an agent. Only an administrator can turn it on. Manual control is broader, since anyone who can update an agent can pause and resume it. There's one exception: if risk detection or an administrator paused the agent, only an administrator can resume it.